**Requirements for a transcript viewer built on the Compliance API**

*Purpose.* An internal web page displays one claude.ai chat from a Claude Enterprise organization. Its data comes from Get chat messages (`GET /v1/compliance/apps/chats/{chat_id}/messages`), called with a Compliance Access Key that has `read:compliance_user_data`.

**R1. Date picker.** The viewer sends the chosen period to the API as range bounds. Bounds are available on `created_at` and `updated_at`, with the operators `gt`, `gte`, `lt` and `lte`. April 2026, for example, becomes `created_at.gte=2026-04-01T00:00:00Z` plus `created_at.lt=2026-05-01T00:00:00Z`.

**R2. Sort toggle.** The toggle sets the `order` parameter to `asc` or `desc`.

**R3. Attachment chips.** On a user message, each entry in `files` gets a chip. The label reads "attachments" because the array covers text attachments as well as uploads: pasted text is listed along with images, PDFs, documents and spreadsheets, in the form claude.ai stored.

**R4. Artifact cards.** An artifact is a versioned document, such as Markdown or code, that the assistant generated or updated in a response. Each entry in `artifacts` becomes a card showing `title` and `artifact_type`:

```json
{
  "id": "claude_artifact_01HqRsTuVwXyZa2BcDeFgH4J",
  "version_id": "claude_artifact_version_01KmNpQrSt3UvWxYz5AbCdEfG",
  "title": "Dashboard Requirements Draft",
  "artifact_type": "text/markdown"
}
```

**R5. Full message text.** The viewer renders `content` in full even when a message has no cards. A report from Claude's Research feature can be missing from `artifacts`, and in that case `content` holds its text.

**R6. Code artifacts.** Artifacts with the ID prefix `cart_` never appear in `artifacts`, so they get no card. A separate screen shows the results of List code artifacts. That screen offers no link back to a transcript, since the endpoint does not identify the chat each code artifact came from.